**Q: My notes for the weekly team doc are always half-finished. Do I have to track down every missing detail myself before asking Claude to write it up?**

Not necessarily. Add connectors, which link Claude to other tools, such as Slack and Google Drive. With those in place, Claude can fill in the gaps when it builds an artifact (a doc, deck, or similar item made from a chat) out of your notes.

Say you give Claude next week's notes and ask for a doc your team can edit, covering what's due, who owns what, and what carried over from last week. Your Slack and Google Drive connectors help Claude complete what the notes leave out. Which artifacts you can make and share depends on your plan.